Before changing a setting for two hundred developers, Mateo wants proof of why turns fail after long thinking pauses. The proxy log shows lengthy requests and timeouts, but not what the client decided to do.

Claude Code's debug file gives the answer for sessions that run through a Claude apps gateway. Mateo asks a developer to reproduce the failure with this command:

```bash
claude --debug-file ./claude-debug.txt
```

He then searches that file for this line:

```text
Error streaming, falling back to non-streaming mode: Stream idle timeout - no chunks received
```

Finding it confirms a stream idle timeout, and the fix is to raise `CLAUDE_STREAM_IDLE_TIMEOUT_MS` in a gateway policy. If developers have set `CLAUDE_CODE_DISABLE_NONSTREAMING_FALLBACK` to `1`, the turn ends with `API Error: Stream idle timeout - no chunks received` instead, and the same fix applies.